# Questions about shipping a custom Claude Approvals classifier

These answers apply to Claude Approvals, in public beta for Team and Enterprise organizations. A custom classifier is a question about a pull request, defined in `def.yml` and named by a rule in `.claude/approvals.yml`.

**What must `def.yml` contain?** Four things: `version` set to the bare number `1`, a one-line `description` of at most 1,000 characters, a `model`, and the question. The question goes in `prompt` or, when long, in a neighboring `prompt.md` of up to 512 KiB. The file `def.yml` itself is capped at 64 KiB. You may add `outputs` (names mapped to types and values), `inputs` (names that a rule can set), a `tools` list, and `budget`, shaped `{ time, cost }`.

**Do the definition and the rule need separate pull requests?** No, one pull request carries both. Merge it when the **Policy files in this change** part of Claude's comment reports no refusal.

**Is "rules still hold on these files" a blocker?** It is not. Editing an enforced rule is expected to raise that warning.

**How long does a run take?** Up to 10 minutes, unless `def.yml` sets a longer time limit. The classifier's line begins as "no result recorded yet".

**Why does the line look the same after the run?** Under an enforced rule it stays put until Approvals evaluates the pull request again. After the time limit has passed, have someone approve or request changes, and it then reads something like "`repo/change_risk`: reported `low` (advisory)".

**What if no line exists?** Verify that the naming rule has a `verdict` and `paths` that match the changed file.